Skills, subagents, and plugins are ways to extend Claude Code other than hooks. Skills give Claude additional instructions and executable commands. Subagents run tasks in isolated contexts. Plugins package extensions so that they can be shared across projects. Hooks differ from all three in being user-defined shell commands that Claude Code runs at specific points in its lifecycle.